**`enforceAvailableModels` (Claude Code managed setting)**

`enforceAvailableModels` builds on `availableModels`, the managed-settings allowlist that restricts which models Claude Code users can select. With the value `true`, the allowlist also applies to the Default model option. It belongs in managed settings, the highest-priority configuration tier, which user and project settings cannot override. On Claude Enterprise, an Owner or Primary Owner can define it in the admin console, or IT can deploy it in `managed-settings.json`.

```json
{
  "enforceAvailableModels": true
}
```